Adding Claude Science app work to Claude, done at claude.ai/move-claude-science, can happen at any time, including after access to the standalone app has ended, and more can be added later. One deadline exists: organizations with HIPAA compliance enabled can't add work after March 31, 2027. On Team and Enterprise plans, an admin may need to allow members to add their app work first, or adding may not be available for the organization yet.